Project tag filters fail in two opposite ways in Claude Platform's Usage and Cost Analytics API (beta header `analytics-usage-cost-2026-08-24`), and each has its own causes. A response with no rows means that the value's case may be wrong, since values are case-sensitive, or that the value is on a tag key that the organization hasn't created. A response with all usage points to an empty entry on a tag key that the organization hasn't created.